Several minor control deficiencies can together amount to a significant concern, and a key control's deficiency may be left only partly mitigated by compensating controls. A potential misstatement may exceed inconsequential without reaching material, or the chance of a material misstatement may be more than remote yet less than reasonably possible. In the SOX guidance of Anthropic's finance plugin, the audit-support skill treats these four situations as indicators of a significant deficiency, a class less severe than a material weakness.